**How do I get tool arguments into Claude Code telemetry, and who receives them?**

Set `OTEL_LOG_TOOL_DETAILS=1`. Without it, Claude Code's OpenTelemetry export leaves tool input arguments and parameters out by default. The data goes only to the OTel endpoint you configure and never to Anthropic. Arguments may still contain sensitive values, so configure your telemetry backend to filter or redact these attributes as needed. The default has exceptions to plan for. In sessions that Claude Desktop owns, tool events name its in-process servers and their tools even with the flag off, and the mobile simulator action event includes some arguments whether or not the flag is set.